**404 when opening a thread stream**

*Getting 404 from a Claude Managed Agents stream URL. The thread definitely exists. What else could it be?*

A 404 on a stream URL has three possible causes: a wrong path, a wrong ID, or a request with no managed-agents beta header at all. The last one surprises people. Thread endpoints are beta-gated, so for a request without the header they simply don't exist. Send `managed-agents-2026-04-01` as the beta header. Then compare your path with the two valid ones:

```
GET /v1/sessions/{session_id}/events/stream
GET /v1/sessions/{session_id}/threads/{thread_id}/stream
```

A tempting mistake is `/threads/{thread_id}/events/stream`, which is not an endpoint, since `/events/stream` exists only at the session level. Finally, recheck the session ID and the thread ID for errors.